Before each sale, an art auction house must turn 4,000 lots into catalog entries. The inputs are photographs of paintings and PDF condition reports in French, Italian and Japanese. Specialists want each claim tied back to its report, and engineers want to trace slow requests. An overnight script currently chains OCR, a translation service and hand-built logging.

Claude Models on Google Cloud (Anthropic managed), the Anthropic-run Claude API accessed through a Google Cloud project, supports the whole pipeline. Vision (images) takes the photographs, PDF support takes the reports, and multilingual support covers the languages. Citations and search results are available for tying claims to material, and batch processing fits the volume. Agent Skills come both pre-built and custom.

For the engineers, OpenTelemetry is available, covering API tracing and SDK tracing. Data residency is supported as well. Each feature's page lists supported models under **Availability**.